Version 0.5.0 of `anthropic-ai/sdk`, the Anthropic PHP SDK for the Claude API, is the minimum for calling `createStream` with named parameters like `model: 'claude-opus-5-6'`. Releases up to and including v0.4.0 took one `$params` array instead. Passing named parameters to one of those older releases throws `Unknown named parameter $model`. Upgrading through Composer resolves the error:

```bash
composer require "anthropic-ai/sdk"
```